The owner of a bike repair shop linked his mailbox to his account, and it works. After he installs Anthropic's small-business plugin in Cowork, a second, unauthorized entry for the same mailbox appears. He wonders whether he has to sign in again.

He does not. Cowork can register a plugin's copy of a connector separately from the owner's own entry, and `shared/connector-neutrality.md` says that when the owner's entry is live, "the connector is connected, full stop." Skills should not report it missing, ask him to authorize the plugin's copy, or send him to the Connectors tab for a tool that already works.

The case differs when only the plugin copy exists and it is unauthorized. That is the ordinary "connect it" path: skills say once that the owner can authorize it from the plugin's Connectors tab or add the connector to their account directly. Either works, and neither ranks higher.